**Q: How do my app and the agent talk to each other in Claude Managed Agents? What is the term I should be looking for?**

The term is events. In Claude Managed Agents, which is in beta, events are the messages exchanged between your application and the agent. They include user turns, tool results, and status updates, so the word covers more than conversational text.

Events are one of the four core concepts. The other three are the agent (model, system prompt, tools, MCP servers, and skills), the environment (configuration for where sessions run), and the session (a running agent instance performing a specific task).